**Troubleshooting: a new route on a Claude Enterprise MCP tunnel doesn't work**

*Situation.* You added a route, the one-line mapping from a name to an MCP server's internal URL, to a running tunnel stack for Claude Enterprise, and a test tool call fails. The symptom suggests which reference page to open.

*No route works and the tunnel client can't connect.* Count the routes first. Above 100, the tunnel client can't connect, and none of its routes work. The Limits and credentials page is where a tunnel's maximums are documented. If you suspect that a credential has aged out, the same page gives credential lifetimes.

*The route count is within the limit, and you suspect the network.* Open Network requirements, which lists the hostnames, the ports and the forward proxy settings for the tunnel, and compare them with your environment.

*Only the new route fails.* Check the proxy settings. An `https://` internal URL needs either `upstream.tls.include_system_cas` set to `true` or a mounted bundle in `upstream.tls.ca_file`. A server address outside the allowed ranges, by default the RFC 1918 private ranges, needs an entry in `upstream.allowed_ips`. The Configuration page is the reference for proxy settings and for chart values.

*The new route works, but older ones broke.* Look at what you changed, since all routes share the proxy settings. The `upstream.allowed_ips` list replaces the default, so it must include the ranges that your other servers use. On the Helm chart with the egress policy on, the first entry in `networkPolicy.egress.mcpServers` ends the default rule that allows all pods in the release's namespace. Consult Configuration for these values.